**`storedVersions` in step 5**

`storedVersions` is the status field of a custom resource definition (CRD) that step 5 of the self-hosted Claude Managed Agents move to Agent Sandbox `v1beta1` sets. Once step 4 has stored every object as `v1beta1`, run these commands once for the cluster, or later GKE versions refuse new sandboxes:

```bash
kubectl patch crd sandboxes.agents.x-k8s.io --subresource=status \
  --type=merge -p '{"status":{"storedVersions":["v1beta1"]}}'
kubectl patch crd sandboxclaims.extensions.agents.x-k8s.io --subresource=status \
  --type=merge -p '{"status":{"storedVersions":["v1beta1"]}}'
kubectl patch crd sandboxtemplates.extensions.agents.x-k8s.io --subresource=status \
  --type=merge -p '{"status":{"storedVersions":["v1beta1"]}}'
kubectl patch crd sandboxwarmpools.extensions.agents.x-k8s.io --subresource=status \
  --type=merge -p '{"status":{"storedVersions":["v1beta1"]}}'
```